**A retry that passes still needs a coverage check**

After a HIPAA-enabled organization strips `code_execution` from a refused Claude API request, the retry may succeed. That outcome isn't proof that the Business Associate Agreement (BAA) covers the remaining features, and the refusal shouldn't be relied on to catch everything uncovered. The refusal is useful for a narrower job: it names the features the API rejected so that they can be removed. It arrives as a `400` `invalid_request_error` reading "The requested features are not available for HIPAA-configured organizations: code_execution."